Reviewing a pull request for a home-repair advice app, a senior engineer sees that a colleague added SDK code to re-send declined questions to a backup model. She asks whether the API could have done that retry itself for their model and platform. It turns out that it can.

Claude Platform has two ready-made ways to recover from a refusal. Client-side fallback, in beta, is middleware that runs in the SDK: the first request comes back refused, and the SDK sends a second one to the next model in the developer's list. Server-side fallback has the API handle the retry, and it needs one request instead of two. For that reason, server-side fallback is the one to use whenever it is available, as it is for this team. Client-side fallback serves SDK users for whom the API can't retry on their model or platform.